Zoom Workplace Pro+ is the account level that the Zoom Mail reference (`zmail-sdk.md`) of the partner-built Zoom plugin for Claude sets as a condition for Zoom Mail integration. "Pro+" means Pro or higher, and the account must also have Zoom Mail. The same file's prerequisites name the eligible plans as Zoom Workplace Pro, Standard Pro, Business or Enterprise. It adds that Pro accounts have Zoom Mail enabled by default, while Business and Enterprise accounts must enable it.